The remote shown next to the TV screen in Claude Code Desktop's iOS Simulator pane controls a tvOS app on an Apple TV simulator: click its buttons to operate the app. The keyboard is an alternative once you've clicked the TV screen. Arrow keys move, **Return** selects, and **Esc** goes back. To enter text, select a text field and type. Swipe and long-press gestures are the exception and must be tested on a physical Apple TV. The pane is in public beta on macOS, and Apple TV simulators need Claude Desktop v18.35363.0 or later.